**Signing in through an identity provider without an `apiKeyHelper` script**

A company that wants its people to reach Claude Code through its own identity provider, with no `apiKeyHelper` script involved, can arrange that through device management as of version 2.1.347. The setup consists of two entries in managed settings, `ANTHROPIC_BASE_URL` and `inferenceIdpOidc`. Anthropic's changelog calls the feature company sign-in through device management.